**Our support UI renders whatever Claude sends back. With thinking on, will customers see half-finished reasoning tangled into the reply?**

No. Thinking, the Claude Platform feature that lets a model such as `claude-opus-5-6` reason before it responds, keeps that work separate from the answer. It resembles the scratch paper a person uses before writing a final solution: Claude works the problem through first and then answers. In a Messages API response, the reasoning is returned in thinking blocks, which sit ahead of the answer, and the answer has a block of its own with the type `text`. Your UI can display the `text` blocks and skip the `thinking` blocks, and customers will read only the finished reply.